**I like to keep everything in one shell. During a restore of self-hosted Claude Managed Agents on Docker Compose, is it fine to configure my client and run Compose commands in the same terminal?**

Use two terminals. Running `docker compose` in the terminal where your client is pointed at the server would pass the client's variables to the server.

Keep the first terminal for Compose commands, such as starting the server's service and, later, the rest of the stack. Open a second terminal, point your client at your server there, and use it to correct the restored records, which includes repeating changes made after the backup and revoking environment keys again. Don't run `docker compose` in that second terminal.